Of the seven claims in a typical decoded Google identity token, five are `iss`, `aud`, `azp`, `email_verified` and `exp`. The remaining pair is what a Claude API Workload Identity Federation (WIF) rule should match, both at once. One is an opaque numeric unique ID that Google never reuses, and the other is an address people can read. Their names are `sub` and `email`, and they appear in the rule's `match` object like this:

```json
"claims": {
  "sub": "104892101234567890123",
  "email": "inference-worker@my-project.iam.gserviceaccount.com"
}
```